**Annotated trace: how the message history grows in a Claude chatbot that uses tools**

Anthropic's Python support example wraps the Anthropic SDK in a `ChatBot` class, stored in `chatbot.py`. Its two main methods are `generate_message`, which calls the Claude API, and `process_user_input`, which handles each incoming customer message. The conversation lives in `session_state.messages`, and counting appends to that list shows what a turn did.

**A plain turn adds two entries.** A customer asks about business hours. The question is appended with role `user`, one API call is made, and the reply text is appended with role `assistant`.

**A tool turn adds four entries.** A customer supplies vehicle details, and the response ends in a `tool_use` block, which is Claude's request to run a tool:

| Order | Role | Content |
|---|---|---|
| 1 | `user` | the customer's text |
| 2 | `assistant` | `response_message.content`, Claude's full response |
| 3 | `user` | `[{"type": "tool_result", "tool_use_id": tool_use_id, "content": f"{result}"}]` |
| 4 | `assistant` | the text of the follow-up response |

Entry 2 is stored before entry 3, and `tool_use_id` repeats the `id` of the `tool_use` block. Between entries 3 and 4 the class calls `messages.create` again, sending the longer history with unchanged `system` and `tools` values. The customer receives the text of that second response.

Entry 4 is a plain string taken from the first text block:

```python
response_text = next(
    (block.text for block in follow_up_response.content if block.type == "text"),
    None,
)
if response_text is None:
    raise Exception("An error occurred: Unexpected response type")
```

When the follow-up contains no text block, the exception fires and entry 4 is never written.